The CloudFormation template and the Terraform file that Anthropic provides for Amazon S3 set up the IAM roles for exactly one encryption key. They deploy customer-owned storage, meaning your own bucket, for Enterprise Frontier Safeguards (beta). Neither file has a supported way to use another key. The steps for switching keys are written for IAM roles that you created with your own tooling.